To request a better credential from her admin, a developer building a usage explorer for a music festival organizer has to say exactly which permission she lacks. She was about to ask for "everything". The error body from Claude Platform's Compliance API already holds the answer:

```json
{
  "error": {
    "type": "permission_error",
    "message": "Missing required scopes. Got: ['read:compliance_activities'] Needed one of: ['read:compliance_user_data', 'read:org_audit']"
  }
}
```

A scope is a permission that a key carries. The list after "Got" shows what her key holds, here `read:compliance_activities`. The list after "Needed one of" shows what would be accepted, so a key with either `read:compliance_user_data` or `read:org_audit` fits this request. The fix is to create a key carrying one of those and resend. Her code should recognize the failure by status code and `permission_error`, since message wording might change over time.